While planning speed tests for a warehouse inventory assistant that uses Claude, a developer checks a saved table of which features are offered on which platforms. One promising option is marked as missing, so she starts to cross it off the plan.

In a measured latency search, which weighs many speed changes on an eval (a scored task set), that table alone is not enough. Before a lever, meaning a change that can shorten the wait, is excluded as "not available", its availability should be confirmed on the lever's own documentation page, freshly fetched.

The reason is that a skip is the one decision the eval never gets to correct, since a lever that is left out is never measured. She fetches the current page. If it confirms the gap, the lever goes on the plan's list of exclusions with that reason beside it.